An engineering director who is skeptical of incident automation asks whether such an agent has a track record or only a demo. Sachin Malhotra, an engineer on Anthropic's Continuous Integration team, reported on the record at his own company in an article dated August 18, 2026. By then, Claude Tag, working in the team's Slack channels, had been the on-call first responder for CI/CD failures at Anthropic for several months. According to Malhotra, Claude authored the first situation report in every recent incident that had one, and it typically published its first analysis within 15 minutes. The director should keep the qualifier in mind: the claim covers recent incidents that had a situation report. Malhotra said the arrangement gave every CI incident an instant first responder and also helped the team's social lives.